# How to add a reusable prompt to Claude Code as a skill

A skill is a reusable prompt or capability that you call with `/name` or that Claude invokes automatically.

1. Pick a scope. Use `.claude/skills/` in the repository for one project, or `~/.claude/skills/` for all your projects on the machine.
2. Create a folder named for the skill and put a `SKILL.md` file in it.
3. Write the configuration as YAML frontmatter, the block at the top of the file. Skills, command files, subagents, output styles and rules are all configured this way, and each type takes its own set of fields.

For example, `.claude/skills/changelog/SKILL.md`:

```markdown
---
name: changelog
description: Drafts a changelog entry from recent commits
---
Summarize the recent commits as a changelog entry.
```

4. Add other fields as needed. The complete list for `SKILL.md` is `name`, `description`, `when_to_use`, `argument-hint`, `arguments`, `disable-model-invocation`, `user-invocable`, `allowed-tools`, `disallowed-tools`, `model`, `effort`, `context`, `agent`, `background`, `hooks`, `paths`, `shell`, `metadata`, `license` and `compatibility`.
5. Run `/changelog`, and commit the project copy so that teammates get it.

**Single-file alternative.** A prompt saved in `commands/*.md` uses the same mechanism as a skill. Its frontmatter takes the skill fields with two omissions, `name` and `paths`. If you need either one, write a skill.

**Do not assume that fields carry across file types.** The lists differ widely in size: a skill accepts the twenty fields above, and a file in `rules/*.md` accepts just `paths`.